Gabriel runs a Model Context Protocol (MCP) server over Streamable HTTP that executes heavy database queries. When a user hits stop, the client simply closes the connection, yet his server keeps grinding through the query because it is waiting for an explicit cancel message.

Under MCP specification revision 2026-07-28, that message is not coming. The revision made closing the SSE (server-sent events) response stream cancel the request on Streamable HTTP (SEP-2575). Servers MUST treat a client disconnect as cancellation, and no `notifications/cancelled` message is required or expected. Gabriel changes his server to watch for the response stream closing and to cancel the request's work at that point. On the client side, a stop button on this transport only needs to close the response stream of the request it wants to cancel.